An online furniture shop generates thousands of product descriptions with Claude Opus 5. The developer's cost spreadsheet has only two numbers, $5 per million input tokens and $25 per million output tokens, and she suspects that bulk jobs and a repeated style guide should be priced differently.

The Claude Platform Pricing page holds the full price list, including batch discounts and prompt caching rates:

https://platform.claude.com/docs/en/about-claude/pricing

Both categories matter to her. Requests sent through the Message Batches API get a 50% discount on input and output. Prompt caching, which lets repeated prompt content be written to a cache and read back, has separate rates. On Claude Opus 5, a 5-minute cache write costs $6.25 per million tokens, a 1-hour write costs $10, and a read costs $0.50. Cache read prices differ by model, so she should look them up on the Pricing page before comparing Claude Opus 5 with Claude Opus 5.6.